**Upgrade triage: which SDK languages need edits to toolset overrides**

Before upgrading a Claude Managed Agents SDK, sort your code by language. The item to check is `configs`, the array of per-tool overrides on `agent_toolset_20260401`. Typed SDKs model each entry as a member of a union discriminated by `type`, with one member for each of the eight built-in tools, such as `BetaManagedAgentsBashToolConfigParams`.

**No edit needed: Python, TypeScript, Ruby.** Entries written as dicts or hashes that hold only `name`, `enabled` and `permission_policy` keep working as written.

**Edit needed: Go, Java, C#, PHP.** Here `configs` is the union itself. Code from an SDK version in which all tools shared one config type has to construct each entry from the type that belongs to its tool. For `web_fetch`, the forms are:

| Language | Construction |
|---|---|
| Go | `BetaManagedAgentsAgentToolConfigParamsUnion{OfWebFetch: &anthropic.BetaManagedAgentsWebFetchToolConfigParams{...}}` |
| Java | `.addConfig(BetaManagedAgentsWebFetchToolConfigParams.builder()...build())` |
| C# | `new BetaManagedAgentsWebFetchToolConfigParams { Enabled = false }` |
| PHP | `BetaManagedAgentsWebFetchToolConfigParams::with(enabled: false)` |

The dots in the Go and Java rows stand for the settings you supply, while the C# and PHP rows show the tool being disabled.

Go wraps the per-tool struct in a union value and selects the tool by arm. The eight arms follow the tool names: `OfBash`, `OfRead`, `OfWrite`, `OfEdit`, `OfGlob`, `OfGrep`, `OfWebFetch` and `OfWebSearch`. Java names no arm; the built per-tool object is handed to `.addConfig(...)`.